**Q: New to this. What exactly do I click to invite someone to a Claude artifact by email?**

Email invitations are in beta on Pro, Max, Ultra, Team, and Enterprise plans. The steps are:

1. Open the artifact and click "Share."
2. Type the email address in the field at the top of the menu. It's labeled "Invite people by email" on Pro, Max, and Ultra plans, and "Add people" otherwise.
3. Select the Invite option that displays the address.
4. Pick "Viewer," "Commenter," or "Editor" under **Their access**.
5. Click "Invite."

On Team and Enterprise plans, an address belonging to someone in your own organization is handled differently: that person is added straight to the artifact, with no invitation sent.